After receiving an automated review on her notebook contribution, a data analyst wonders who examined her changes and what they were looking for.

If the review came from the `review-pr` slash command in the anthropics/claude-cookbooks repository, the analysis was delegated. The command's third step has Claude use the Task tool to hand the work to a separate agent, chosen with this setting:

```
subagent_type: "code-reviewer"
```

Claude passes the diff and the changed files to that agent, which is meant to perform a thorough code review. The command lists five things that the code-reviewer agent analyzes:

- Code quality and best practices
- Potential bugs or issues
- Security concerns
- Performance considerations
- Documentation and comments

Once the code review is complete, Claude presents it to the user who ran the command.